An internal IT helpdesk bot calls Claude through Microsoft Foundry and uses a quick-response deployment. Its developer is filling in the backup list for declined tickets and has two candidates in mind: the slower deployment of the same model, or the quick deployment of another one.

Neither is the right pick. On Microsoft Foundry, fast mode has its own model IDs, so the deployment named for a fallback has to be chosen with the ID in view. Each fallback should name a deployment of a different model, without `-fast`. The first candidate fails because it is the same model, and the second fails because it carries `-fast`.

The rule applies to client-side fallback, where SDK middleware retries a refused request on another model, and to a retry that the developer writes by hand. In both cases the developer picks a non-`-fast` deployment of another model.